The agents at a call center work on virtual desktops hosted in a data center. Their administrator, Grace, installed Claude on one of them, but Cowork won't run, and she can't tell which requirement the desktop is missing.

The host itself may be the limit. Virtual machines and VDI (virtual desktop) environments without nested virtualization, which lets a virtual machine run inside another one, aren't supported, so Cowork in Claude Desktop for Windows can't run on these hosts.

Grace doesn't have to guess. In Claude Desktop she goes to Help > Troubleshooting > Show Logs and reviews the file supported-features-info.json, which lets her see exactly which check is failing. If her virtual desktops lack nested virtualization, Cowork is unsupported on them.